A startup founder has tau2-bench, Sierra's benchmark for agentic tool use, installed for Anthropic's "Picking the Right Model" workshop. The sample settings file lists several providers, and she has an account with only one of them.

One key is enough. The workshop's τ-bench setup guide has her copy the example file in the repository:

```bash
cp .env.example .env
```

She then opens `.env`, finds the `ANTHROPIC_API_KEY=` line, and replaces `<your_key_here>` with her real key. The lines for OpenAI, ElevenLabs, Deepgram and OpenRouter can stay exactly as they are, because the workshop does not use them. The guide's smoke test runs both the agent and the simulated user on `anthropic/claude-haiku-4-5`, and its list of prerequisites names only one key, `ANTHROPIC_API_KEY`.